`merchant_agent/changes.py` and `merchant_agent/gates.py` are the modules behind merchant writes in the `anthropics/commerce-agents` reference. The model does not apply a merchant write itself. Each write is staged, is subject to guardrails, and is applied on the host's mark. In the commerce-builder Claude Code plugin, the commerce-merchant-operations skill covers this pattern, and `/review-commerce-agent` lists it as the conversion for a merchant agent whose writes are applied by the model.